**Entry conditions and continue conditions: two sets of rules for a no-gap MCP tunnel change**

Changing a Claude Enterprise MCP tunnel on one Docker Compose host without a gap means overlapping two Compose projects. One set of rules decides whether you may begin, and another decides whether you may keep going. They fail differently.

**Before you begin**

- The tunnel is under its tunnel client limit.
- `setup`, `mcp-proxy` and `tunnel-client` are the only services that `docker-compose.yaml` may define.
- The same file is free of `name`, `networks`, `ports`, `container_name` and named volumes.
- No MCP server uses the first project's Docker network. The new project is given a network of its own.

Failing any of these rules out the method, and the change is deployed with a gap.

**While you work**

| After you | Read the new project's | Continue only if |
|---|---|---|
| Start the new proxy | `mcp-proxy` log | It shows `mcp-proxy listening` |
| Start the new tunnel client | `tunnel-client` log | It shows `relay authenticated` and no `at capacity` line |
| Make tool calls from Claude | `mcp-proxy` log | It shows `request completed` with status `200` or `202`, and no call fails |

A failure here doesn't end the method. Leave the first project running, remove the new one, undo or correct the edit immediately, and then try again.

Capacity comes up in both sets. Checking the tunnel client limit at the start doesn't replace reading the new tunnel client's log for `at capacity`. The first project is stopped only after all three rows of the table have passed.